# Glossary: Claude Platform identifiers from late August and early September 2026

**`ant apply`.** A command added in version 1.30.0 of the `ant` CLI on September 3, 2026. It reads resource descriptions from files in a repository, prints a plan for approval, and then creates or updates agents, environments, skills, memory stores, and deployments.

**`BetaContainerSkill`.** The beta Messages type for a container Skill reference. It was called `BetaSkill` until the SDK releases of August 27, 2026: Python 1.2.0, TypeScript 0.122.0, Go 1.68.0, Java 2.59.0, Ruby 1.67.0, and C# 12.44.0.

**`claude-lock.json`.** The lockfile that `ant apply` writes. Commit it, so that the next run on a developer's machine or in CI updates the existing resources instead of creating new ones.

**`client.beta.skills.delete()`.** The SDK method for removing a Skill. Starting with the six August 27, 2026 versions listed above, it deleted the Skill and all of its versions together.

**`input_transformations`.** A response field that reports thinking blocks (the blocks that hold a model's reasoning) that the API dropped. The September 1, 2026 release described it under the `thinking-binding-controls-2026-08-01` beta header.

**`prefix_mismatch_behavior`.** A setting enabled by that same beta header. It chooses between rejecting and dropping a replayed thinking block that fails the Claude Fable 5.1 check that nothing before the block has changed.

**`"updates"`.** The third value of `thinking.display`, added in beta on September 1, 2026 with the `thinking-display-updates-2026-08-18` header. Reasoning returns with an empty `thinking` field, as it does under `"omitted"`. The short progress notes that Claude Fable 5.1, Claude Mythos 5.1, and Claude Fable 5 write between tool calls return as text, with at most one `thinking` block before a tool call.